# What a Claude Code Plugin Is, According to the Automation Recommender

The claude-code-setup plugin, published in the GitHub repository anthropics/claude-plugins-official, contains a skill named claude-automation-recommender. Claude uses that skill to scan a codebase and suggest Claude Code automations. The skill is read-only: it analyzes files and does not modify them. One of its reference files, the plugins reference, covers plugin recommendations.

That reference defines plugins as "installable collections of skills, commands, agents, and hooks." A plugin is therefore a package that can bring several kinds of automation at once, and it is installed with `/plugin install`.

Three commands manage plugins:

```bash
# Install a plugin
/plugin install <plugin-name>

# List installed plugins
/plugin list

# View plugin details
/plugin info <plugin-name>
```

The first and third commands take the name of a plugin. The second takes no argument and shows the plugins that are already installed.

The catalog in the plugins reference has a stated limit. Every entry comes from the official repository. Community plugins do not appear in it, and Claude is told to use web search to discover them.

The skill also says when installing a plugin is the thing to suggest. It names four situations:

1. The user wants to install Claude Code automations from Anthropic's official repository or from another shared marketplace.
2. The user needs multiple related capabilities.
3. A team wants standardized workflows.
4. Claude Code is being set up for the first time.